**Predictable along a row, uncertain between rows**

Raise effort on one Claude model and expect to pay more: that held for each model tier measured across two cost-reduction programs. Compare two different tiers and no such guarantee exists, since the costs measured for one can fall within the range measured for the other. A search for the cheapest configuration can trust the first ordering but has to measure the second on the app's eval. These are the within-row cost rule and the cross-tier overlap of the model × effort grid.